A podcast network's research assistant gathers guest backgrounds through many tool calls. Its developer has been writing "try to keep it short" into the prompt, with little effect. Task budgets on Claude Platform fit this need. They tell Claude how many tokens it has for the whole agentic loop, covering thinking, tool calls, tool results and output, so that it can prioritize work and wrap up gracefully. The feature is in beta, works only on select models, and requires the beta header `task-budgets-2026-03-13`. Claude Opus 5.6 on the Claude API is one supported model. In the Python SDK, the header goes in `betas`:

```python
client = anthropic.Anthropic()

with client.beta.messages.stream(
    model="claude-opus-5-6",
    max_tokens=128000,
    output_config={"task_budget": {"type": "tokens", "total": 64000}},
    messages=[{"role": "user", "content": "Research this week's guest."}],
    betas=["task-budgets-2026-03-13"],
) as stream:
    response = stream.get_final_message()
```